**Q: Is there any point in streaming a Claude API request that uses tools? I assumed streaming only helps with plain text answers.**

It helps with tools too. When you combine tool use with streaming in the Claude API, your application gets real-time updates while Claude is generating the tool arguments, meaning the JSON input for the tool it has decided to call. Your interface can react while those arguments are being written, which makes the experience feel more responsive.

One detail shapes what you see. By default, the Anthropic API buffers argument chunks and validates each complete top-level key-value pair before sending it, so the updates tend to come in bursts after short delays.